The `anthropic-workspace-id` response header on the Claude API lets a developer verify that two requests ran in the same workspace: compare its value on the two responses. This matters for cache diagnostics, which explains prompt cache misses and needs the previous and current requests to share an organization and workspace. On Claude Models on Google Cloud (Anthropic managed), the check is different, and the workspace ID in the two request URLs is what gets compared.